**What's the right order of steps for "This attestation may have a comment that couldn't be loaded"?**

There are two steps, and clearing is not one of them.

1. Reload the Security posture page in claude.ai and try again.
2. If the message is still there after the reload, contact your Anthropic account team.

Leave the attestation uncleared both before and after the reload. Clearing deletes any comment on the attestation, and that deletion cannot be undone. It might not even help, because the message can still be on every attestation afterward. You could lose a comment and remain exactly as blocked as before.